A second-year art teacher, Hana, volunteered to run her school's AI workshop next month. She found the slides and facilitator guide in the Claude Academy course AI Fluency for pK-12 Train the Trainer and wonders whether she can simply read through them the night before, since she has not studied the underlying ideas herself.

The course recommends a different order. Before facilitating, an educator should complete AI Fluency for pK–12 Educators. The reason is that facilitators should build their own fluency with the 4D Framework (Delegation, Description, Discernment, and Diligence) before guiding others through it. This is a recommendation, and Hana has a month to follow it. She completes AI Fluency for pK–12 Educators first, then uses the Train the Trainer kit to lead her colleagues.